**Q: A customer just clicked approve for my Claude Linked billing app and landed on my callback URL. What do I verify before trusting it?**

Check two query parameters. In Linked billing, the beta Claude Platform OAuth feature that bills Claude API requests to a customer's own Claude organization, `auth.claude.com` redirects the browser to your redirect URI after approval. First, `state` must equal the value your back end stored when it started the approval, which shows the same browser returned. Second, `iss` must be `https://identity.anthropic.com/users`, which shows Claude sent the callback. Stop when either one is absent or different. In Python, with `params` holding the callback's parameters and `state` the stored value:

```python
import secrets

if not secrets.compare_digest(params.get("state", "").encode(), state.encode()):
    raise ValueError("state does not match")
if params.get("iss") != "https://identity.anthropic.com/users":
    raise ValueError("iss does not match")
```